**I enabled `clear_tool_uses_20250919` and nothing was removed on the first few turns. Is it broken?**

Probably not. Tool result clearing, part of the Claude API's context editing beta (header `context-management-2025-06-27`), activates only when the conversation context grows beyond your configured threshold, so a short conversation is left alone. After the threshold is crossed, the API does the work automatically: it clears tool results chronologically, beginning with the oldest. Every cleared result is replaced by placeholder text, which tells Claude that something was removed at that spot. One exception applies: an async tool call answered with `status: "running"` is never cleared, and neither are its results.